**Extra beta header for multiagent?**

*I already use Claude Managed Agents through the Python SDK. Do I need another beta header before adding subagents?*

No. The SDK adds the `managed-agents-2026-04-01` beta header by itself on every `client.beta.agents.*` and `client.beta.sessions.*` call. Multiagent sessions, in which a coordinator agent delegates to other agents, need no header beyond that one. This Python call configures delegation without passing any header:

```python
agent = client.beta.agents.create(
    name="Research assistant",
    model="claude-opus-5-6",
    system="Delegate independent sub-questions to copies of yourself. When a request needs dozens of sources read, start a workflow run.",
    multiagent={"type": "multiagent_20261001",
                "subagents": {"type": "enabled", "predefined_agents": [{"type": "self"}]},
                "workflows": {"type": "enabled"}},
)
```

The value `multiagent_20261001` is the `type` of the configuration block, not a header.